**Q: What is `/claude-api customer-zdr-eligibility` for, and does it work in every Claude Code setup?**

This subcommand of the `claude-api` Agent Skill writes code that checks which of your end customers are eligible for zero data retention (ZDR). You invoke it like this:

```text
/claude-api customer-zdr-eligibility
```

It does not work everywhere. The subcommand needs the latest version of Claude Code, and it is unavailable in any of these situations:

- Claude Code is running through a cloud platform.
- Claude Code is running through a Claude apps gateway.
- Telemetry is turned off.

If you can't use it, confirm that Claude Code is up to date and that none of those three conditions applies.